**Isn't the sandbox on automatically?**

I figured commands run by an agent built with the Python Agent SDK were sandboxed out of the box. I'm about to deploy on a Linux server. Is there anything to do?

**Answer:** Yes, two things. First, switch it on: the `enabled` key of `SandboxSettings` turns on sandbox mode for command execution, and its default is `False`.

```python
from claude_agent_sdk import ClaudeAgentOptions

options = ClaudeAgentOptions(sandbox={"enabled": True})
```

Second, check the machine. The sandbox depends on platform support, and on Linux it also needs tools like `bubblewrap` and `socat`. If an enabled sandbox fails its startup check, the Python SDK by default runs commands unsandboxed and writes a warning to stderr. Adding `"failIfUnavailable": True` to the settings makes it stop instead.